A signature request with a signing order and a due date can be sent straight from a Claude chat. The document itself can come from either of two directions: Claude drafts the contract, or Claude generates the document from one of the user's own templates. These abilities depend on connecting Lumin, the contract and e-signature plugin listed on the Claude marketplace, and the templates in question are the user's Lumin templates.